**Two ways to measure word overlap in Claude's legal summaries**

A prompt that asks Claude to summarize legal documents usually needs testing and tuning before it is ready for production. The recommended approach is an empirical evaluation: define success criteria first, then judge the summaries systematically with a mix of quantitative and qualitative methods. Five metrics are worth considering for such an evaluation: ROUGE scores, BLEU scores, contextual embedding similarity, LLM-based grading and human evaluation.

ROUGE and BLEU both compare a generated summary with a reference summary, meaning a summary of the same document that serves as the standard for comparison. Legal experts can write these references. The two metrics ask different questions about the comparison.

ROUGE measures how much the generated summary overlaps with the expert's reference. Its emphasis is primarily on recall, which makes it a useful check on content coverage. A team that wants to know whether Claude's summary of a sublease agreement covers the material in the expert's version would look at ROUGE.

BLEU began as a metric for machine translation and can be adapted to summarization. It measures the precision of n-gram matches, where an n-gram is a run of n consecutive words or tokens, between the generated text and the references. When the BLEU score is higher, the generated summary shares more of its phrases and terminology with the reference.

The contrast is recall against precision. ROUGE leans toward whether the reference's content shows up in Claude's output, and BLEU reflects whether the wording that Claude produced matches wording found in the references. Both can sit in the same evaluation.